Swapping in new instructions for a Claude Managed Agents agent involves stating both what the new value is and which version it applies to. In Go, the version being updated is read from the existing agent object and passed through `anthropic.Int`, while a new system prompt is passed through `anthropic.String`. Both values travel in one struct given to `client.Beta.Agents.Update` in the Anthropic Go SDK's beta namespace, and that struct's type is `anthropic.BetaAgentUpdateParams`.

```go
params := anthropic.BetaAgentUpdateParams{
    Version: anthropic.Int(agent.Version),
    System:  anthropic.String("You are a helpful coding agent. Always write tests."),
}
updatedAgent, err := client.Beta.Agents.Update(ctx, agent.ID, params)
```